Request headers are not part of the prefix that the Claude API's preserved-thinking check compares when it verifies that the conversation before a replayed thinking block is unchanged. One exception needs attention. A beta that makes the API inject a tool server-side, as code execution and the web-search fallback do, changes the tool set. That change happens even when the request body is identical to the previous one.